**Starting a Claude Managed Agents run: stream first, message second**

To hand work to an agent in an existing Claude Managed Agents session and follow what it does, the Claude Cookbook's MongoDB Atlas fraud-review example keeps a fixed order. It opens the stream, posts the opening instruction while the stream is open, and passes the stream to `run_gate_loop`, the example's function that iterates over the events. The instruction is a `user.message` event listing the transaction IDs in `PENDING`. The Python SDK calls involved are `client.beta.sessions.events.send` and `client.beta.sessions.events.stream`.

```python
kickoff = {
    "type": "user.message",
    "content": [
        {"type": "text", "text": "Review these flagged transactions: " + ", ".join(PENDING)}
    ],
}
with client.beta.sessions.events.stream(session_id=session.id) as stream:
    client.beta.sessions.events.send(session_id=session.id, events=[kickoff])
    gate_result = run_gate_loop(stream, send_result, handlers=HANDLERS, resolver=resolver)
```